**Working out why a Claude response shows no reasoning**

Start with the request itself: was it easy? The most probable explanation is that Claude answered directly, as adaptive thinking allows. Next, ask whether the chosen model thinks by default, since some stay off until `thinking` is set. After that, look for a forced tool call, which puts the call at the start of the response. Last and least likely, see whether your code altered the thinking setting in the middle of a tool loop. Any of the four leaves a Claude API response without a `thinking` block.